Between jobs, an electrician named Bogdan checked a Claude task on his Android phone and found it waiting at a wholesaler's login page. A friend's instructions mentioned a side panel icon, but those steps were written for a computer.

The phone steps differ slightly. The task was using Claude's cloud browser, a browser on Anthropic's servers that is in beta and rolling out gradually on Pro, Max, and Ultra plans. On iPhone and Android, Bogdan opens it from its card in the chat or task by tapping the card or tapping "Open." He selects "Take control," signs in, and returns control with "Hand back," the mobile wording of "Hand back to Claude." Claude can see what he enters, and it stays signed in to the wholesaler's site in that task, able to act as him, unless he signs out first.